**If my vault has no token for an MCP server, the session just skips that server, right?**

No, it still tries to connect. Claude Managed Agents (beta) looks through the vaults attached to the session, which are stores of per-user credentials, for an MCP credential whose `mcp_server_url` matches the server. When nothing matches, the connection goes ahead without authentication. A server that requires authentication makes that attempt end in an error.

So an authentication error from an MCP server can mean that no credential matched at all. Check two things: that the right vault ID was passed in `vault_ids` when the session was created, and that one of its credentials carries the `mcp_server_url` of the server the agent is connecting to.